**New to self-hosted Claude Code runners. Do I have to pass environment variables from my wrapper to Claude Code myself?**

That depends on how you launch it. A wrapper script is the executable the runner starts in place of the Claude Code binary, set with `--exec-path`, in Claude Code self-hosted environments (public beta on Team and Enterprise plans). Your wrapper inherits the whole managed environment meant for the Claude Code child process, including any environment variables the server provides. If the script ends with `exec`, all of it propagates with no extra work:

```bash
exec "$CLAUDE_RUNNER_CLAUDE_BIN" "$@"
```

`CLAUDE_RUNNER_CLAUDE_BIN` is the absolute path to the runner's own Claude Code binary. If the wrapper spawns the child in some other way, forwarding becomes your job, and you should forward the full environment.